Claude Platform on AWS does not rely on the Developer API keys issued from the Claude Console's API keys page. It uses keys of its own, and the place to create them is the AWS Console. A developer who normally creates keys at `platform.claude.com/keys/api-keys` therefore follows a different path when working with Claude Platform on AWS.